**Prepping for a customer call: can Claude catch me up?**

I've got a call coming and normally I'd open the CRM, then scroll back through our channel, then stitch it together myself. Honestly I'd love to skip that.

**Answer:** Ask Claude Tag for a brief. Claude Tag is Claude added to your team's channel as @Claude, and with the CRM connected there it can combine the CRM record with what the team has said in the channel into a single brief. It posts that brief in a thread, where you can ask follow-up questions about anything you want expanded. Your team's sales channel is the place to request it, provided it has the CRM connection. A very recent call may not be logged yet, so check the record's last activity too.